**Writing a two-way answer for a pull request classifier**

A classifier that answers a yes-or-no question in Claude Approvals can't use `true` and `false` as its values. Write `"yes"` and `"no"` instead, and keep the quotes. The words `error`, `incomplete`, and `complete` are also off limits as values, and no output may be called `severity`. Spell every name and value with lower-case letters, digits, and `_` only, as in `breaking_change`. These rules govern the `outputs` key of a custom classifier's `def.yml`. Organizations on Team and Enterprise plans can use Claude Approvals in public beta.

```yaml
outputs:
  breaking_change: { type: criteria, values: ["yes", "no"] }
```